# Code review: `offline_access` in an MCP Server's resource metadata

A pull request for a Model Context Protocol (MCP) server tries to get refresh tokens for its users by editing the server's Protected Resource Metadata. Here `notes.read` is the server's own example scope.

```json
{ "scopes_supported": ["notes.read", "offline_access"] }
```

**Reviewer:** Please remove `offline_access`. It is the scope, originally from OpenID Connect (OIDC), that a client uses to ask the Authorization Server for a refresh token, and it is not resource-specific. MCP SEP-2207 (created 2026-02-04, Final; the current MCP specification is authoritative) says MCP Servers SHOULD NOT list it here or in the `scope` parameter of `WWW-Authenticate` headers. Its authors considered mandating the scope in resource responses and rejected that as an anti-pattern that misrepresents what the resource requires.

```json
{ "scopes_supported": ["notes.read"] }
```

**Author:** Our Authorization Server uses OIDC. Isn't there a different rule set for that?

**Reviewer:** No. A separate OIDC-specific specification was also rejected. The SEP chose one unified approach that works for pure OAuth and OIDC deployments alike.

**Author:** Then what does the server need to change for SEP-2207?

**Reviewer:** Nothing is required. The proposal is fully backward-compatible: MCP Servers don't have to make changes, clients that already request `offline_access` keep working, and so do Authorization Servers that already check client capabilities. The guidance adds to existing required behavior without altering it.

**Author:** Would merging my version break anything?

**Reviewer:** The SEP says implementations that skip the guidance remain functional but may see suboptimal behavior, namely missing refresh tokens or unnecessary token issuance. I still want the second version, since the first implies our resource requires refresh tokens.